**Too many tool descriptions, too little room**

Fatima runs operations for an events agency, and her developer has connected their agent to servers for chat, ticketing, a database and more. He worries that descriptions of all those tools will crowd out the actual conversation, and he has sketched a script that picks a handful of tools by hand before each request.

The Claude Agent SDK already handles this with MCP tool search. When many MCP (Model Context Protocol) tools are configured, their definitions can take up a significant portion of the context window. Tool search withholds the definitions from context and loads only those Claude needs for each turn.

Tool search is enabled by default, so the developer has nothing to switch on and can drop the script. If one server's tools should be present at full schema from the first turn, setting `alwaysLoad: true` on that server's config exempts them from tool search deferral.